**Q: Claude asked for a binary that isn't installed in my minimal container. Do I raise an exception and abort the conversation?**

Continue the conversation and report the failure to Claude. For the bash tool (`bash_20250124`) on the Claude API, a missing command gets a `user` message holding one `tool_result` block. Set `tool_use_id` to the `id` of the `tool_use` block that requested the command, put the shell's "command not found" line in `content`, and set `is_error` to `true`, which marks the call as failed:

```json
{
  "role": "user",
  "content": [
    {
      "type": "tool_result",
      "tool_use_id": "toolu_01A09q90qw90lq917835lq9",
      "content": "bash: nonexistentcommand: command not found",
      "is_error": true
    }
  ]
}
```